A consultant has tuned a conveyor-belt sizing assistant on Claude Opus 4.5, settling on 16,000 tokens of upfront reasoning per request. Two factories want to host it themselves, and each sends a list of platforms it could use.

The consultant can sort those lists by support for extended thinking, the legacy Messages API setting that takes `budget_tokens`. For Claude Opus 4.5 its status is available on six platforms:

- the Claude API
- Amazon Bedrock (bedrock-runtime)
- Claude Platform on AWS
- Claude Models on Google Cloud, Anthropic managed
- Claude Models on Google Cloud, Google managed
- Microsoft Foundry hosted on Anthropic

Two similar-sounding options do not qualify. Amazon Bedrock without the bedrock-runtime label and Microsoft Foundry hosted on Azure list only Claude Haiku 4.5 for extended thinking. The feature as a whole is deprecated, and Claude 4.7 and later models do not support it.